**Annotated request: each MCP connector field, read top to bottom**

Below is a Python Messages API request to Claude Opus 5.6 that uses the MCP connector (beta). With this feature, Claude calls tools hosted on a remote MCP server, and the connection to that server is made on Anthropic's side.

```python
client.beta.messages.create(
    model="claude-opus-5-6", max_tokens=1024,
    betas=["mcp-client-2025-11-20"],
    mcp_servers=[{
        "type": "url",
        "url": "https://example/sse",
        "name": "example-mcp",
        "authorization_token": token,
    }],
    tools=[{
        "type": "mcp_toolset",
        "mcp_server_name": "example-mcp",
        "default_config": {"enabled": False},
    }],
    messages=[...],
)
```

**`mcp_servers`** is an array, and every element describes one server connection. Its `type` is `"url"`, and `url` gives the server's address. The `authorization_token` is optional and can be omitted.

**`name`** labels the server. Choose something brief that is made only of ASCII letters, digits, hyphens and underscores. Claude Opus 5.6 and Claude Sonnet 5.6 can answer other names with a 400.

**The `mcp_toolset` entry** in `tools` is mandatory. Deleting it while keeping `mcp_servers` produces a validation error, because the two parameters are required together.

**`mcp_server_name`** ties the toolset to its server by repeating the server's `name`, here `example-mcp`. A server takes exactly one toolset, so neither zero nor two references are valid.

**`default_config`** is optional and sets defaults for all of the server's tools. The value shown, `{"enabled": false}` in JSON, selects allowlist mode, in which every tool starts out disabled. The companion field `configs`, also optional and absent from this request, carries overrides for individual tools and is keyed by tool name. An allowlist uses it for the tools that should differ from the default.